**An existing LLM gateway changes the provider choice**

If an LLM gateway that speaks the Anthropic Messages API is already running in the organization, Claude Desktop on 3P should not be configured for Amazon Bedrock directly. In that setup the AWS credentials stay with the gateway, which also identifies individual users and is the only thing the app authenticates to. Devices need no preparation. The administrator gets this behavior by choosing the gateway provider.